**Q: I'm updating the command-development skill in plugin-dev. I figured I'd put the detailed new specs straight into SKILL.md since it's the main file. Sound right?**

No. The maintenance guidelines for Anthropic's command-development skill, which covers Claude Code slash commands, say to keep SKILL.md focused on core fundamentals and to move detailed specifications to `references/`. There are six guidelines in all:

1. Keep SKILL.md focused on core fundamentals.
2. Move detailed specifications to `references/`.
3. Add new `examples/` for different use cases.
4. Update frontmatter when new fields are added.
5. Use imperative/infinitive form throughout.
6. Test that examples work with current Claude Code.

The split matches the skill's progressive disclosure design, in which Claude loads references and examples as needed for the task.